Sales decks at a medical-device reseller are built in Google Slides and in PowerPoint on the web, and a developer searching the cloud session list for those conversations with Claude finds none.

They sit in the other list. The Compliance API treats office add-in sessions as local sessions, returned by `/v1/compliance/apps/sessions/local`, even when the add-in runs in the Microsoft 365 web apps or in the Google apps. The `product_surface` field names the app:

- Claude for Microsoft 365 (stable coverage): `office_agents/excel`, `office_agents/powerpoint`, `office_agents/word`, `office_agents/outlook`
- Claude add-ins for Google apps (beta coverage): `office_agents/google_docs`, `office_agents/google_sheets`, `office_agents/google_slides`

For slide work, the values to match are `office_agents/powerpoint` and `office_agents/google_slides`. Only Claude Enterprise organizations can call these endpoints.